**I tend to freeze once the numbers are in front of me. Will Claude tell me where to look in a practice case?**

Yes, if you ask which questions to focus on. In Claude Academy's case practice example, Claude writes a practice guide with two lists.

The key questions include what is driving the current profitability issue, which business segment offers the best growth opportunity, what the risks are and how to mitigate them, and what success looks like in 12 months.

The analyses to complete are a profitability breakdown by product line, customer segment economics (CAC vs. LTV, meaning customer acquisition cost against lifetime value, by segment), competitive positioning, and growth scenario modeling.